"Qualify inbound leads in seconds" is the claim Lusha makes for the lead scoring feature of its Claude plugin. To produce a ranking, contacts and companies are measured against the user's ideal customer profile (ICP), sales history and live signals, and an explanation accompanies every score. Lusha's page in the Claude marketplace names this capability "Lead scoring and ICP fit."